A teammate pastes a Claude Console link into chat, and a developer at a bike-share operator opens it to configure her fleet-rebalancing assistant. The workspaces look foreign. Earlier that day she had signed in to a different Anthropic organization.

Claude Console links open in whichever Anthropic organization the browser is signed in to. When setting up Enterprise Frontier Safeguards (beta) on Claude Models on Google Cloud (Anthropic managed), she enters through Google Cloud before following such links:

1. Go to Claude Platform in the Google Cloud console and select the project.
2. Select **Anthropic managed**.
3. Click **Open Claude Console**.

She then verifies the organization under **Settings** > **Organization**. The **Google Cloud project number** row must show her project's number, which is different from the project ID. If that row is missing, she is probably in another organization.